**How can I show "revision N is being reviewed" in my UI?**

I need a signal for when each grading round begins in Claude Managed Agents, plus a counter.

**Answer:** Listen for `span.outcome_evaluation_start`. For sessions with an outcome (beta), it's emitted when the grader, which checks work against your rubric, starts evaluating one iteration loop:

```json
{
  "type": "span.outcome_evaluation_start",
  "id": "sevt_01def...",
  "outcome_id": "outc_01a...",
  "iteration": 0,
  "processed_at": "2026-03-25T14:01:45Z"
}
```

Besides `type`, it carries `id`, `outcome_id`, `iteration` and `processed_at`. Treat `iteration` as a 0-indexed revision counter. A value of `0` marks the first evaluation, `1` marks the re-evaluation after the first revision, and the count continues that way. So `iteration` tells you how many revisions came before the current round.